**A deleted memory file reappears in the sandbox**

A memory file that the agent deleted can return after a sync, carrying the store's latest content. In Claude Managed Agents self-hosted sandboxes, a beta feature, one cause is that the memory was changed in the store during the same window between syncs. Because deletions count as changes, this is a conflict. For stores attached with `access: "read_write"`, the worker restores the file from the store's version, so the deletion does not take effect.